**Getting bounding boxes from Claude as JSON**

*Boxes come back from Claude mixed into sentences. Regex parsing is painful. Better way?*

Use structured outputs, the Claude API feature where you define a schema for the response. With a schema in place, the coordinates arrive as machine-readable JSON and not as prose. One workable design is an object that holds an `[x1, y1, x2, y2]` array for every element Claude detects, where the first pair is the top-left corner and the second pair is the bottom-right corner. Your prompt should still ask explicitly for absolute pixel coordinates, since Claude performs poorly when asked for normalized values such as a `0` to `1000` range.